Owners wondering whether their information will be sold, used for training or turned against them get these answers from Anthropic: data is not sold, the contents of connected tools are not used to build competing products, and on Team and Enterprise plans business data is not trained on by default. Ownership of inputs, outputs and data stays with the customer. The statements appear on the Claude for small business page.